**Declaring consent once for many subscriptions**

Adaeze operates an automation platform whose gateway receives MCP webhooks for many customers under `/hooks/`. She wants servers to accept those URLs without sending a challenge to each one.

The MCP Events extension (SEP-3415, 2026-10-05) lists a receiver-published well-known document among its ways to confirm that an endpoint wants deliveries. The callback URL's `https` origin serves `/.well-known/mcp-webhook-receiver.json`, which declares the path prefixes that accept MCP webhook deliveries:

```json
{"receivers": ["/hooks/"]}
```

A callback URL covered by the document is verified, with control of the origin as the proof of intent, so no challenge POST is needed. This suits gateways and integration platforms that front many subscriptions and can publish same-origin static content. Receivers that cannot publish on their delivery origin use the verification handshake, a server-configured allowlist or out-of-band verification.